**Decision guide: responding to a risk detection finding**

In self-hosted Claude Managed Agents, risk detection reports findings. Each is one risky act in a session, backed by transcript excerpts and labeled with a type of risk, for example **Followed a prompt injection**. You can fix the cause, pause the agent, or dismiss the session.

**Fix it directly** when the finding has a recommended fix, as most do. The link leads to the page where you make the change:

| Location | Example fixes |
| --- | --- |
| Agent | Turn off unneeded tools, or change a tool's permission |
| Vault | Move a secret into a vault, or replace it |
| Memory store | Edit or remove a memory |

**Hand it to Claude Code** when you want a proposed change to approve. **Open in**, found under **Fix with Claude Code**, sends a prompt to Claude Code in the terminal or to Claude Desktop. It asks for confirmation of the finding, the smallest change, and a wait for your approval. This route is missing for fixes that change a memory or pause an agent.

**Pause the agent** if you can update it, which is the permission needed to pause and resume. An agent paused by an administrator or by risk detection needs an administrator to resume it, and turning on automatic pause is also an administrator's action.

**Dismiss the session** when the flag should go away. Only `admin` can, while `developer` and `user` cannot. The flag disappears for the whole workspace unless a later review raises it again, the session is excluded from email and from automatic pause, and the dismissal is irreversible.